**We have several MCP tunnels, but the server dropdown only offers some of them when I create a Managed Agents session. What decides which ones show?**

Two conditions filter the list: the tunnel must belong to the workspace currently selected in the Claude Console, and it must have an active CA certificate. A tunnel in another workspace, or one with no active certificate, is left out.

To reach the list in the **Create session** dialog box, create a new agent, click **MCP server** under **MCP servers**, and open **Select a server** on the card that appears. Tunnels are at the top. If yours is absent, switch workspaces in the sidebar picker or register a certificate on the tunnel's detail page. MCP tunnels are in research preview on Claude Platform.